To call `https://api.zoom.us/v2/chat/users/me/messages` on a user's behalf, an app needs an access token to send as a Bearer credential. It obtains one by first redirecting the user to Zoom's consent URL and then trading the returned auth code for tokens:

```javascript
const authUrl = `https://zoom.us/oauth/authorize?response_type=code&client_id=${CLIENT_ID}&redirect_uri=${REDIRECT_URI}`;

const tokens = await exchangeCodeForToken(code);

fetch('https://api.zoom.us/v2/chat/users/me/messages', {
  headers: { 'Authorization': `Bearer ${tokens.access_token}` }
});
```

This is the User OAuth sequence that the Zoom Plugin's API Selection Guide shows for the Zoom Team Chat API.